**Q: Data's in S3. Which boto3 call starts the Claude finetune on Bedrock?**

Use `create_model_customization_job` on the `bedrock` client, with `customizationType="FINE_TUNING"`. This Python code follows the August 2024 Claude Cookbook tutorial on finetuning Claude 3 Haiku on Amazon Bedrock:

```python
import boto3

bucket_name = "YOUR_BUCKET_NAME"
s3_path = "json_mode_dataset.jsonl"
job_name = "anthropic-finetuning-cookbook-training"
custom_model_name = "anthropic_finetuning_cookbook"
role = "YOUR_AWS_SERVICE_ROLE_ARN"
output_path = f"s3://{bucket_name}/finetuning_example_results/"
base_model_id = (
    "arn:aws:bedrock:us-east-1::foundation-model/anthropic.claude-haiku-4-5-20251001-v1:0:200k"
)

bedrock = boto3.client(service_name="bedrock")
bedrock.create_model_customization_job(
    customizationType="FINE_TUNING",
    jobName=job_name,
    customModelName=custom_model_name,
    roleArn=role,
    baseModelIdentifier=base_model_id,
    hyperParameters={
        "epochCount": "5",
        "batchSize": "4",
        "learningRateMultiplier": "1.0",
    },
    trainingDataConfig={"s3Uri": f"s3://{bucket_name}/{s3_path}"},
    outputDataConfig={"s3Uri": output_path},
)
```

Pass an AWS service role ARN as `roleArn`. The `trainingDataConfig` argument holds the S3 URI of your dataset, while `outputDataConfig` points to an S3 path for the output. Note that the tutorial's base model ARN contains `anthropic.claude-haiku-4-5-20251001-v1:0:200k`, although its title names Claude 3 Haiku.